Changing or removing a piece of text in a saved memory file uses a single command in the Claude API memory tool. To change text, Claude supplies `path`, `old_str` and `new_str`. To delete text, it leaves `new_str` out, and the handler drops `old_str` with no replacement. That command is `str_replace`, shown here in its deleting form:

```json
{
  "command": "str_replace",
  "path": "/memories/preferences.txt",
  "old_str": "Favorite color: blue"
}
```

In both cases the recommended success reply is a line-numbered snippet of the updated file, preceded by `"The memory file has been edited."`